While debugging a recipe-digitizing app, a developer finds `file_011CNha8iCJcU1wXNR6q4V8w` in a log line and can't tell whether it was a photo of a handwritten card or a cookbook PDF. The first idea is to loop over every stored file until the ID matches.

Claude Platform's Files API has a direct lookup. In the Python SDK, `client.files.retrieve_metadata(...)` takes one file ID and returns that file's metadata, including `filename` and `mime_type`:

```python
import anthropic

client = anthropic.Anthropic()

file_info = client.files.retrieve_metadata("file_011CNha8iCJcU1wXNR6q4V8w")
print(f"Filename: {file_info.filename}")
print(f"MIME type: {file_info.mime_type}")
```

The MIME type names the file's format, which also shows the Messages API block it belongs in: `"image"` for images, `"document"` for PDFs and text documents. The call needs SDK 0.124.0 or later and no beta header, since the Files API is out of beta. It is not available on Amazon Bedrock or Google Vertex AI.